**Am I right that the Savri connector lets Claude list, create and delete funnels, but has no tool for funnel statistics?**

That is mistaken on the last point. The Savri Claude Connector has four funnel tools, and one of them is for funnel stats. The full set is `savri_list_funnels`, `savri_create_funnel`, `savri_delete_funnel` and `savri_get_funnel_stats`. Savri's listing in the Claude marketplace counts funnels among the traffic data that Claude can read, and it also says that funnels can be created or deleted directly from chat. The four funnel tools are among the 15 that the connector for the Savri web analytics platform exposes.